**Which source name fits which job in Claude Code**

Fetching a single plugin from a git repository by URL calls for the plugin source `url`, because `git` is valid only as a marketplace source, the object that locates the marketplace file. Linking directly to a `marketplace.json` file also uses the name `url`, but as a marketplace source. Besides `url`, the names `github` and `npm` work on both sides. Three names are limited to plugin entries and cannot locate a marketplace: `git-subdir`, `archive`, and `command`.